Every zip file exported from Claude Desktop in Claude for Government carries the exporting tenant's ID as a label, and the import compares that label with the tenant you're currently signed in to. A file from a different tenant fails the check, and the fix is to pick one exported in yours. Claude Desktop reports the mismatch with the words "That export was made in another organization".